**Get Queue Statistics**

Get Queue Statistics is one of the eight Work endpoints in the beta Environments part of the Claude API. It returns statistics about the work queue for an environment. The request uses GET and identifies the environment in the path, with no work item identifier:

```
GET /v1/environments/{environment_id}/work/stats
```

The `{environment_id}` placeholder selects the environment whose queue is being described.